At a back-to-school night, a parent asks the principal whether what teachers type into the school's AI assistant ends up teaching the AI, and what stands behind the handling of details about her son.

The principal's school uses Claude for Teachers, and Anthropic makes two statements that answer her. Claude for Teachers data is not used for model training purposes. Student information is protected by Anthropic's K-12 Data Processing Agreement. When a school or district adopts Claude for Teachers as an organization, Anthropic provides that agreement at the school or district level, and the school or district holds it. An administrator accepts the student data privacy agreement as part of setting up the organization.